# How to start offering EFS to customers through a cloud platform

These steps are for a company that serves Claude to its customers through AWS or Google Cloud and wants to add Enterprise Frontier Safeguards (EFS). With EFS, eligible customers use supported models and their safety data goes to a bucket that the company or the customer holds. Offering it is in beta and requires Anthropic's approval.

1. **Confirm that the traffic uses the Messages API.** No other API is listed for EFS customer traffic. That holds on the Claude API, Amazon Bedrock (bedrock-runtime), Claude Platform on AWS, and both the Anthropic managed and Google managed versions of Claude Models on Google Cloud. The status is beta on each one.

2. **Write down the exact platform name.** "AWS" and "Google Cloud" each refer to two offerings, and the next steps depend on which you use.

3. **On Amazon Bedrock (bedrock-runtime), pick a Fable model.** Your choices are Claude Fable 5.2, Claude Fable 5.1 or Claude Fable 5. Then follow the Bedrock-specific setup steps, which also cover applying.

4. **On Claude Models on Google Cloud (Google managed), choose from the same three.** Support is limited to Claude Fable 5, 5.1 and 5.2. Use the Google Cloud setup steps for that platform in place of the Claude Platform steps.

5. **On Claude Platform on AWS, go to setup.** Its model support reads "All models". Follow the setup guidance for other platforms, which Claude Models on Google Cloud (Anthropic managed) also uses.

For any other platform where you can offer EFS, contact your cloud provider's account team.